A contract review can call for several approvers at once while the routing tool handles only one finding per run, and that gap can leave approvers uninformed. In Anthropic's claude-for-legal repository, a review might name the Deputy GC, CISO, Privacy Officer, CFO and business owner, yet `escalation-flagger` sends findings onward singly. One person could receive the memo while four never hear of it. The commercial-legal plugin addresses this risk with escalation-fan-out reconciliation, a step in its `stakeholder-summary` skill, which turns a completed review into a short summary for the business.